**When an outreach draft runs long, does the small-business plugin have Claude trim a few words from each sentence?**

No. The Slop Test in the outreach-composer skill of Anthropic's small-business plugin sets word ceilings by message type, such as 120 words for a cold first touch, and says that a draft over its ceiling should be cut rather than tightened. That means removing whole parts of the message. Three parts go first: the opener, the credentials paragraph and the closing summary. The file's explanation for choosing those three is that "none of them earn their space."